`"global"` is the inference geo that lets Claude inference run in any available geography for better performance and availability. A workspace migrated from the legacy US-only opt-out allows only `"us"`. If its data residency requirements have changed, add `"global"` to the allowed geos and make it the default. With the Admin API, both fields go inside the `data_residency` object of an Update Workspace request:

```json
{
  "data_residency": {
    "allowed_inference_geos": ["us", "global"],
    "default_inference_geo": "global"
  }
}
```

The default must be one of the allowed geos.